# Decision guide: which check fits which quality of an Agent Skill's output?

Evaluating an Agent Skill involves several kinds of check. An assertion is a verifiable pass/fail statement about the output, and not every quality should become one. Match the quality to the method.

| What you want to check | Method |
|---|---|
| Valid JSON, correct row count, a file that exists with expected dimensions | Assertion graded by a verification script |
| An observable or countable property that you aren't checking with code | Assertion graded by an LLM |
| Writing style, visual design, whether the output "feels right" | Human review |
| Which of two skill versions gives the better overall result | Blind comparison |

**Choose a script when code can decide.** For mechanical checks a script is more dependable than LLM judgment, and you can run it again in every iteration. "The output file is valid JSON" is an assertion of this programmatically verifiable kind.

**Choose an LLM grader for the simplest setup.** Hand it the outputs and the assertions and ask for a verdict on each. Specific, observable assertions ("The bar chart has labeled axes") and countable ones ("The report includes at least 3 recommendations") give it something definite to look for.

**Choose a person for subjective qualities.** These resist decomposition into pass/fail checks, so keep assertions for objective matters and let human review catch the rest.

**Choose blind comparison when two versions compete.** An LLM judge sees both outputs with no indication of which version made which. It scores holistic qualities, namely organization, formatting, usability and polish, on its own rubric, and it has no bias about which version "should" win. Use it in addition to assertion grading, because two outputs can pass every assertion and still differ significantly in quality.